Match recaps in a fantasy-football app arrive slowly, so its developer puts a tighter cap on how much Claude writes in each recap. The cap adds nothing to the Claude API bill, and she plans to ship it without testing because it looks harmless.

In latency optimization on the Claude API, "adds no cost" describes dollars only. A change with no added cost can still alter the model's answers, and this applies to limits, caching and streaming alike, because every workload differs. No change counts as free or safe until the project's eval, its set of tasks for scoring answer quality, shows that quality held.

She runs the capped and uncapped versions in the same run, on the same tasks, from the same client, and compares both eval scores and wait times. If the app had no eval, the cap would remain a proposal, with its timing labeled "quality not checked".